A contributor on a slow review cycle would like to check his marketplace changes on his laptop before he pushes them, instead of waiting for the pull request check.

The `validate-plugins` GitHub action in `anthropics/claude-plugins-community` can be run locally. He first exports five environment variables and creates the temp directory:

```bash
export ACTION_PATH=.github/actions/validate-plugins
export VALIDATE_TMP=/tmp/validate-plugins
export BASE_REF=origin/main
export MARKETPLACE_PATH=.claude-plugin/marketplace.json
export ALLOWED_HOSTS="github.com gitlab.com bitbucket.org"
mkdir -p "$VALIDATE_TMP"
```

The marketplace path and the host list match the defaults of the action's `marketplace-path` and `allowed-hosts` inputs. With the variables in place, he runs the action's scripts with bash from `$ACTION_PATH/scripts/`, beginning with `00-detect-changes.sh` and ending with `90-report.sh`.